To give a wine-cellar inventory agent a head start, its developer copied last season's notes into `/mnt/memory/user-preferences` on the company server. Jobs that use those preferences now fail. Emptying the folder doesn't help.

The agent runs on Claude Managed Agents (beta) in a self-hosted sandbox, and that path is the `mount_path` of an attached memory store (`mountPath` in Java and PHP, `MountPath` in C# and Go): the directory where the worker downloads the store's memories. The worker insists on creating this directory itself when it claims the session, and it removes the directory when it is finished with that session. If it finds anything at the path, an empty directory included, it fails the work item it claimed.

The fix is to remove the hand-made folder entirely and keep only the writable parent, `/mnt/memory`.